# Worked example: one conversation with an inventory MCP App

An inventory connector ships an MCP App. Its view, meaning the UI that Claude renders for a tool call, supports `inline` and `fullscreen`, and its `ui://` resource sets `preferredDisplayMode` to `fullscreen` to ask for the side panel without a click. The user works in Claude on the web, in a wide window, in a conversation that has the side panel. Claude creates a new view for every tool call.

**Call 1.** The side panel is empty and nothing stands in the way, so the stock table opens beside the conversation.

**The user closes the panel.** The stock table was showing at the time, so the user has now closed a view from this connector. Had the panel been showing views as tabs, closing the last tab among the inventory connector's views would have counted the same way.

**Call 2.** The new view renders inline. The resource's preference hasn't changed, but the earlier close in this conversation keeps the view where it is.

**The user clicks the expand button.** This is the icon that Claude shows above an inline view. Opening one of the connector's views with it ends the effect of the earlier close. Reloading the page would have ended it too.

**The user opens an artifact in the side panel.**

**Call 3.** The view stays in the conversation once more, for a different reason: the side panel is showing something else. A file or another connector's view in the panel would have the same result.

Calls 2 and 3 look alike to the user, and neither one points to a fault in the app's code.